`errors`, an optional object on a hillclimb/v2 `Variant` (one compared version in `state.json`), counts attempts that produced no score. Its inputs are failed attempts from `errors.jsonl` and rows marked `status:truncated`. The object has three parts: `total`, `truncated`, and `by_class`, which maps each error class to a count. The report displays the tally as a "WARNING N not scored" badge, and none of these attempts enter the variant's means.

```ts
errors?: { total: number, by_class: { [cls]: number }, truncated: number }
```